Someone looking for breakout room API methods for the Zoom Meeting SDK on the web will often find them in examples written for Client View, where they appear on `ZoomMtg`. Those examples do not establish that Component View (`ZoomMtgEmbedded`) offers the same methods. Whether the needed API exists must be checked for the particular view that the app uses. The caution against assuming parity between views comes from the Component View breakout rooms reference in the Zoom plugin, a partner-built Claude plugin in Anthropic's knowledge-work-plugins GitHub repository.